`schedule` is a read-only attribute of the `anthropic_beta_deployment` data source in the Anthropic Terraform provider (public beta). It describes a recurring cron schedule for a Claude Managed Agents deployment. Its presence enables scheduled execution, and a null value means the deployment is manual-only. The cron variant also includes computed timestamps, covering the next fire times and the last run.

```hcl
output "schedule" {
  value = data.anthropic_beta_deployment.example.schedule
}
```